A school office administrator keeps copying text out of email, calendars and shared files and pasting it into Claude. He wonders whether Claude could reach those places itself.

Plugins in the Claude Marketplace answer that question. A plugin connects a team's apps, data and tools to Claude, and the marketplace presents plugins as the way to add the apps, data and tools that teams use every day. He would go to the "Add plugins" part of claude.com/marketplace and browse for the ones that match his office. Examples listed there include Gmail, which searches an inbox, Google Calendar, which manages a schedule, and Google Drive, which searches, reads and uploads files.